Why would one agent save and another fail on the same freshly installed self-hosted Claude Managed Agents server? Compare their definitions. The one with the default toolset is accepted and simply runs with no web tools, reporting no error about it. The one that names a web tool and leaves it on, or names an MCP server, can't be saved yet. In each case the missing piece is a server setting, for web tools or for MCP servers, both of which are off after installation.